`user_consent_recorded` and `user_consent_revoked` are the consent activity types in the Compliance API Activity Feed (`GET /v1/compliance/activities`). The feed returns one of these activities only if it has an `organization_id`. The time at which the activity was recorded makes no difference, so the condition applies to old and new consent activities alike.